**Is grepping for `20251101` enough?**

*Searched our monorepo for that suffix to find every Claude Opus 4.5 call and fixed all the hits. We're on the Claude API. Done?*

Not yet, because that search misses the model's second ID. Claude Opus 4.5 answers to two names:

```text
claude-opus-4-5-20251101
claude-opus-4-5
```

The shorter one is the same model's ID without a date. On November 23, 2026, Anthropic scheduled both for retirement on the Claude API on January 22, 2027. Search for `claude-opus-4-5`, which matches both strings, and migrate every hit before that date. The recommended replacements were `claude-opus-5-6` or `claude-opus-5-5`. Once a model is retired, the Messages API returns a 404 `not_found_error` for requests to it.